**Qualified Health: routing patients to clinicians**

Qualified Health's platform surfaces patients who meet its guideline-based clinical criteria directly in clinicians' existing workflows, where clinicians review them. It also generates supporting documentation that traces each finding back to source data. Anthropic's case study says this approach shortens the path from identifying a patient to treating one while preserving clinician oversight.